An online coding school auto-repairs sample solutions when a lesson changes. The developer wants Claude to try each repair cheaply and escalate only when the result is wrong, but some lessons have thin tests and instructors sometimes wait for the output.

On the Claude Platform this means running at a low level of the effort parameter (the control over thinking, tool calling, and self-verification) and re-running failures at a higher level. Two conditions decide whether it suits the school. First, the policy needs a failure signal, such as tests. A checker that passes bad work lets those failures through, and they never get the second run. Second, every first-pass failure takes two runs' worth of wall-clock time, so the saving is paid for in latency on those tasks. The developer should apply the policy to lessons with dependable tests, where instructors can accept the longer wait on failures.